Samuel, an engineer at an education startup, has a question before running `/champion-kit:patterns` on his repo: when a helper scans files and returns findings, what stops odd text from being executed or used without his knowledge?

In the Champion Kit plugin for Claude Code, that helper is `repo-scout`, a read-only agent, and the command receiving its report applies three rules. If any value in the report isn't in a safe form, the command drops the whole report. It never runs the reported values as commands. And it shows Samuel each finding so he can confirm it before it's used.

The same handling applies whenever `maturity`, `hackathon`, `climb` or `faq` hands its reading to `repo-scout`.